`claude plugin validate`, when given a directory, decides what to check from what it finds there. The Claude Code command looks first for `.claude-plugin/marketplace.json`. If that file doesn't exist, it validates `.claude-plugin/plugin.json`. If neither manifest exists, it validates the component files: skills, agents, and commands. For a directory that holds both manifests, Claude Code v2.1.289 or later validates the marketplace and also the plugin's manifest and component files.

```bash
claude plugin validate ./my-plugin
```